May 6, 2026 is the cutoff date behind Claude Code's default renderer for sessions that fetch feature flags from Anthropic. People whose first use of Claude Code fell on that day or later open in fullscreen rendering (a research preview), while those who began sooner open in the classic renderer. Overriding conditions are checked ahead of the date, including `CLAUDE_CODE_NO_FLICKER`, `CLAUDE_CODE_DISABLE_ALTERNATE_SCREEN=1`, a failed fullscreen start, `tmux -CC` in iTerm2, SSH to Windows, a saved `tui` setting, screen reader mode, and attached background sessions.